Testing a sales-forecast connector, a developer sees a `401` and later a `200` in the proxy output. She fears the first number means something is misconfigured.

In the `mcp-proxy` log of a Claude Enterprise MCP tunnel, each `request completed` line has two fields to read. `request_host` tells you which connector the line belongs to, so find the one with your connector's hostname. `status` is your MCP server's response.

A `200` or `202` at the time of the request means the tunnel works. A `401` before sign-in is normal, so hers needs no fix if it came before the member signed in with **Connect**. No line for the call, or another status, means finding where the request failed by reading the tunnel client's and proxy's logs. For research preview tunnels in claude.ai, this holds on release 3.0.0 or later.